Wanting to stop restricting folders, Elise, an administrator at a video production company, deleted the entries from the folder list one by one. Now editors report that Claude Desktop allows no workspace folder at all.

This is how the Enterprise Admin Console, Anthropic's hosted console for Claude Desktop 3P settings, treats an emptied list. When the last entry is removed from a saved **Allowed workspace folders** list, the list remains set and empty, and an empty list allows none. **Allowed plugin MCP servers** behaves the same way.

To lift the limit, Elise returns to **Organization settings > Desktop 3P**, finds the **Allowed workspace folders** row, and selects **Not set** in that row. An empty list is the right state only when the goal is to allow no folders, or no plugin MCP servers.